**Why a server-wide MCP hook never fires in Claude Code**

A hook meant for every tool of an MCP server stays silent if its matcher is just the server prefix, for example `mcp__brave-search` or `mcp__memory`. Letters, underscores and hyphens are all exact-match characters, so the value is compared whole against tool names, and no tool has that name. Appending `.*` turns the matcher into a regular expression that matches the server's tools, giving `mcp__brave-search__.*` or `mcp__memory__.*`.

```json
{ "matcher": "mcp__memory__.*" }
```